**I've used a few voice platforms. What agent management tools does the Speko plugin give Claude, by name?**

The Speko plugin's Claude marketplace listing includes these tools for managing voice agents:

```
agents.create
agents.get
agents.delete
agents.deploy
agents.duplicate
agents.calls.list
agents.config_structure.get
agents.graph.get
agents.graph.replace
agents.apply_prompt_fix
agents.apply_stack_fix
```

Going by their names, the first five cover creating, fetching, deleting, deploying and duplicating an agent. The others list calls, get the config structure, get or replace the agent's graph, and apply a prompt fix or a stack fix. All of them share the `agents` prefix.